**How Claude Desktop becomes a Claude for Government client**

Claude Desktop does not start out connected to an agency's environment. Freshly installed, it connects to claude.ai. What redirects it is a per-device setting, the bootstrap address, which tells the app where to reach Claude for Government. The setting is named `bootstrapUrl`, and its value is the Claude for Government host followed by a fixed path:

```text
https://<claude-for-government-host>/gateway-api/user/bootstrap
```

On managed devices, the configuration profile that carries this address also hides the option to sign in to claude.ai.

The remaining settings are not placed on the device by hand. Which products and features are available, which models a person can use, connectors, usage limits and a banner message are all set on the tenant and organization configuration pages of the Claude for Government portal. Each user receives them on signing in.

Two prerequisites follow from this arrangement. The first is network reach: Claude Desktop on every device has to be allowed to contact the Claude for Government host, because that host carries both the app's configuration and model inference.

The second is a working account. Claude Desktop signs people in to the same accounts that the portal uses. Before deployment, the IT administrator checks with the tenant administrators that every user can sign in, meaning that a routing rule covers them, and that every user has a seat tier with at least one model enabled. The administrator's own test account needs the same check.